# Timeline of a Component View join

Component View is the embeddable form of the Zoom Meeting SDK for Web. The `zoom-meeting-sdk-web` skill in the partner-built Zoom plugin for Claude sets out a minimal architecture for it in five stages, all starting from the browser page.

**Stage one: the signature.** The page requests a Meeting SDK signature from the backend. In the skill's example, this is a JSON POST to the sample endpoint `/api/signature`, and a response that is not ok ends the attempt with a thrown error.

```ts
const sigRes = await fetch('/api/signature', {
  method: 'POST',
  headers: { 'Content-Type': 'application/json' },
  body: JSON.stringify({ meetingNumber, role: 0 }),
});

if (!sigRes.ok) throw new Error(`signature_fetch_failed:${sigRes.status}`);

const { signature, sdkKey } = await sigRes.json();
```

**Stage two: the client.** `ZoomMtgEmbedded.createClient()` returns the instance on which the later calls are made.

**Stage three: initialization.** The minimal call is `client.init({ zoomAppRoot })`, where `zoomAppRoot` is the DOM element hosting the meeting. The skill's example adds four more options: `language: 'en-US'`, `patchJsMedia: true`, `leaveOnPageUnload: true` and `customize: { video: { isResizable: true, popper: { disableDraggable: false } } }`.

**Stage four: the join.** The page calls `client.join({ signature, sdkKey, meetingNumber, userName, password })`. Two of those five values, `signature` and `sdkKey`, are the ones read from the backend's response in stage one.

**Stage five: presentation.** The architecture closes with layout, style and customize options applied around the embedded meeting container.